**Setting a Slack channel up for Claude Tag**

The beta Claude Tag API has an endpoint called Set Up Slack Channel. It sets a Slack channel up for Claude Tag and responds with the channel and the channel's identifier.

```
POST /v1/organizations/claude_tag/slack_channels
```

A request may include `settings`, the Claude Tag settings for the channel. When `settings` is present, it is applied the same way that an update to the channel would apply it.

Sending the request twice is allowed. A channel can already be set up by three routes: in claude.ai, through Claude's first use in the channel, or through an earlier API request. Whichever route was taken, the endpoint hands back the existing channel.

A check with Slack comes before any channel is set up. Claude's Slack app asks Slack to confirm three things: that the channel belongs to the workspace, that it is not archived, and that the app can see it. A channel that does not pass this confirmation produces a 404 response.

The work that follows happens in two steps. The first sets the channel up, and the second applies `settings`. Because the steps are separate, the first can succeed while the second is refused. In that case the caller receives the refusal as the response, but the channel remains set up, and every one of its settings is unset. The error carries the channel's identifier in `details.slack_channel_id`, so the caller still learns which channel the request set up.